**`ANTHROPIC_MODEL` and `ANTHROPIC_DEFAULT_MODEL` on a self-hosted runner**

Setting `ANTHROPIC_MODEL` or `ANTHROPIC_DEFAULT_MODEL` in a runner's environment doesn't choose the model for self-hosted Claude Code sessions on Amazon Bedrock or Google Cloud's Agent Platform. The runner, which starts sessions on your infrastructure, removes both variables from the environment it hands to sessions, even though the Claude Code setup examples for those providers set `ANTHROPIC_MODEL`. Anthropic's control plane sends each session's model instead, and a session that starts without one uses Claude Code's default for the provider. Self-hosted environments are in public beta on Team and Enterprise plans.